A finance lead at a logistics company gets a message from the engineering team: their route-planning assistant, built on the Claude API, will need more room next quarter. Someone suggests a shortcut. If the company puts a large sum into the account now, the thinking goes, Anthropic will move it up to a higher level.

That plan would not work. Usage tiers on the Claude API are assigned automatically, and no deposit or purchase moves an account to a higher tier. Paying money in advance for that purpose does nothing to the tier. The team has two other routes. Once they are using at least 50% of their current rate limits, they can request higher ones in the Claude Console. For custom limits or committed capacity, the company should contact Anthropic's sales team.